Samuel, a school librarian, has finished Lesson 4 of Claude Academy's AI Fluency for Educators course. He wants something to show his principal, more practice for himself, and eventually a way to teach these skills to students.

Each goal has its own next step. The lesson after Lesson 4 offers a short quiz that earns a completion badge. For more practice, the AI Fluency: Framework & Foundations course provides extended work with the 4Ds (Delegation, Description, Discernment, Diligence) across all contexts. Completing it also earns a completion badge, which he can use to showcase his AI fluency skills to colleagues and administrators. For his third goal, the Teaching AI Fluency course is the one for educators curious about bringing AI Fluency to their students.